**The session-start notification for `cwd` matches**

The session-start notification is a one-line plugin suggestion in Claude Code. It appears before the user sends a first message, when two conditions hold: the plugin's `cwd` relevance signal matches the working directory, and the plugin isn't installed. The `cwd` signal is a list of glob patterns in the `relevance` block of the plugin's `marketplace.json` entry. In the terminal, the marketplace also has to be allowlisted in managed settings before users see any suggestion from it.